**Two of our deploy jobs can edit the same Bedrock agent at once. Is there a way to stop one from silently clobbering the other's change?**

Use the `version` body parameter of the Claude Managed Agents Update Agent endpoint on Amazon Bedrock (beta), which exists to prevent concurrent overwrites. Read the agent's current version from a create or retrieve response, then send that number with your update:

```json
{"name": "My First Agent", "version": 1}
```

If the number differs from the version that the server currently holds, the request fails. The value is an int32 and has to be at least 1 when you specify it.

The check is opt-in. Leaving `version` out, or sending it as null, applies the update unconditionally, so both of your jobs need to send it.